Would switching fetch styles give richer records or bigger batches? A developer at a craft beer distributor wonders this while deciding whether to replace an hourly time-range download of Claude organization events with something that resumes from a bookmark.

The Compliance API Activity Feed calls these two styles window polling (a range bounded by `created_at.gte` and `created_at.lt`) and cursor-driven incremental reads (a cursor saved from one response and passed on the next request). Both return identical `Activity` objects, so the database table and its test fixtures stay unchanged. The constraints match as well: `limit` is capped at 5,000 per page, and requests count against 600 per minute per parent organization.

What differs is the state that the client persists between calls. Window polling suits stateless workers on a fixed schedule, while cursor-driven reads need durable storage for the cursor. The developer should decide on that basis.